**Checking current spending before deciding on a request**

A finance lead named Devon reviews asks for larger Claude budgets every Friday. Before saying yes, he wants to know how much each person has already spent, and he has been writing to people one by one to find out.

The Claude API can supply that context alongside the request itself. The List Spend Limit Increase Requests endpoint, `GET /v1/organizations/spend_limit_increase_requests`, belongs to the beta organization part of the API reference. In its results, pending requests include a live `spend_summary` for the requester, the person who asked for the increase. In the documented example, that object carries fields such as `amount`, `currency`, `period` and `period_to_date_spend`.

The live summary is promised for pending requests, so Devon narrows the list by passing `pending` in the `status[]` query parameter and reads `spend_summary` on each item.